Reading five real answers before and after a Claude API cost change is enough to approve prompt caching, but it cannot approve a cheaper model or a lower effort setting. Caching is a free win: it lowers spend without lowering output quality, so on a path with no eval it can ship, reported as measured on cost alone. A model, effort or budget change alters what Claude can do. Such tradeoff levers remain proposals, not applied, until an eval covers the affected path.